**Q: Could someone show me a realistic policy skill for Claude Code, not a toy?**

Claude Academy's AI-native SDLC playbook uses this file, saved as `.claude/skills/secure-api-review/SKILL.md`:

```markdown
---
name: secure-api-review
description: Apply the API security standard. Use whenever creating or
  modifying an external-facing endpoint, reviewing API code, or
  generating an OpenAPI spec.
---
# Secure API review
When you create or change an API endpoint:
1. Authentication: every endpoint requires the gateway JWT;
   no anonymous routes outside /health.
2. Input validation: validate request bodies against the OpenAPI
   schema and reject unknown fields.
3. Audit: every state-changing endpoint emits an audit event with
   actor, action, entity and timestamp.
4. Data classification: fields tagged pii in the schema must never
   appear in logs or error messages.
Run scripts/check-endpoints.sh and include its output in your summary.
```

The frontmatter between the `---` lines holds the `name` and a `description` that states when the skill applies. The body lists four numbered rules covering authentication, input validation, audit and data classification. Its last line has Claude run the repo's own check script and report the output in its summary.